Hana's Windows app joins a client's Zoom call as an ordinary attendee and is told it lacks the right to record. She wants to know which failures call for asking the host. The Zoom plugin's Windows Meeting SDK local recording example (anthropics/knowledge-work-plugins) sorts the result of `CanStartRecording(false, 0)`, the check for local recording by the current user, into three cases.

```cpp
SDKError err = g_recordController->CanStartRecording(false, 0);
if (err == SDKERR_SUCCESS) {
    return true;
} else if (err == SDKERR_NO_PERMISSION) {
    g_recordController->RequestLocalRecordingPrivilege();
    return false;
} else {
    std::cerr << "Cannot start recording: " << err << std::endl;
    return false;
}
```

`SDKERR_SUCCESS` means that recording can start. With `SDKERR_NO_PERMISSION`, the code asks the host through `RequestLocalRecordingPrivilege()` and still returns false for now. Any other error is logged as an inability to record, and no request is sent.